Needing video without learning a timeline is how one Claude marketplace plugin describes the people it supports. Some of them publish content, such as creators, bloggers, youtubers, podcasters, marketers and editors. Others are engineers, founders, designers, product managers, builders, educators and small business owners, and teams are included too. The plugin addressed to this audience is Cardboard, an AI video editor.